Fifteen tools come with one documentation connector in the Claude marketplace. Grouped by name, five mention nodes: `list_nodes`, `create_node`, `update_node`, `move_node` and `delete_node`. Two mention pages (`edit_page`, `write_page`) and two mention sessions (`get_session_state`, `discard_session`). The remaining six are `checkout`, `save`, `read`, `search`, `diff` and `update_config`. This set of 15 belongs to the Mintlify connector, which connects Mintlify to Claude.